A `managed-settings.json` file is the policy file that an administrator places at a platform's system path so that Claude Code applies the organization's settings on that machine. Claude Code treats a syntax error in this file as fatal. If the contents aren't valid JSON, Claude Code refuses to start, and the error it prints names the file. An administrator whose plugin policy misbehaves on a machine should count a file that didn't parse among the first symptoms to check.